**Q: Before I write any code to create Zoom users and schedule meetings for them, what access do I have to set up?**

The "User and Meeting Creation Chain" guide in the Zoom plugin for Claude (anthropics/knowledge-work-plugins) lists three prerequisites.

First, you need a Zoom app that authenticates with either Server-to-Server OAuth or OAuth. The guide marks Server-to-Server OAuth as the recommended option.

Second, two scopes (named API permissions) are required: `user:write:admin` and `meeting:write:admin`.

Third, you need admin privileges on the Zoom account.

For role-based access control (RBAC) and permission validation middleware, the guide points readers to a separate document named Authorization Patterns.